**Q: Where does the report math live in report-pack?**

It lives in a different skill. Report-pack, part of Anthropic's Small Business plugin, tells Claude not to rebuild report logic inside report-pack, because the `report-builder` skill owns the spec, the math and the workbook. The spec is the description of what the report tracks, and the workbook is the XLSX file the owner receives. Report-pack's job is to invoke `report-builder` with the owner's description of the pack or the name of a saved one, add context from the `business-pulse` skill, and deliver the result. An owner who wants to change what the pack tracks is pointed back to `report-builder`.